A developer maintains a plugin that lawyers use for lease work. He would like it to point people toward helpful community tools when a task wraps up, but he wants the wording to stay short and easy to decline.

The related-skills-surfacer skill, part of the legal-builder-hub plugin in Anthropic's claude-for-legal repository, suggests community-built legal skills, and it says that other plugins can include a light check at the end of a task. It supplies this wording:

```
"The legal-builder-hub found a community skill that might help with this kind of thing: [name] — [one-line]. Want to take a look?"
```

The message credits the legal-builder-hub with the find, gives the community skill's name and a one-line description, and asks whether the user wants to take a look. It belongs at the end of the task, and including it is optional for the plugin.